**Q: Where does the employment-legal international-expansion skill get its background on my company, and where does the header on its outputs come from?**

Both come from the plugin's configuration file:

```
~/.claude/plugins/config/claude-for-legal/employment-legal/CLAUDE.md
```

The international-expansion skill, part of Anthropic's claude-for-legal repository, tells Claude to read three things from that file: the jurisdictional footprint, the escalation table and any existing expansion notes. It also tells Claude to prepend the work-product header found in the file's `## Outputs` section. That header isn't the same for everyone. It differs by user role, and the skill points to `## Who's using this` for the role.